**Matching an artifact task to its Enterprise capability**

Admins on Claude Enterprise plans can grant artifact tasks one at a time in a custom role. Access to the standalone app at claude.ai/design comes from Claude Design [standalone], while creating and editing design systems comes from Design systems. Spreadsheets that users and Claude edit together need Sheets (beta), and boards for sketching and arranging ideas need Whiteboards (beta). Starting from a particular template calls for the matching capability: Design, Docs, Slides, Data, or Motion.